**`inferenceBedrockBearerToken`**

`inferenceBedrockBearerToken` is a string configuration key in Claude Desktop on 3P (Claude Desktop set up for third-party inference), available since version 1.2581.0 and labeled **AWS bearer token** in the app. It stores a static bearer token that the app uses for inference. With the Bedrock Mantle provider, Amazon Bedrock's Anthropic-native API surface, this key carries the Mantle token, which is an Amazon Bedrock API key. Where a provider supports profile credentials or helper-script credentials, those are the preferred choice over a static token.